A security reviewer at an online bookshop is reading the design of a new shopping assistant and asks how it knows whose order history to show. Her worry is that the model might pass along another customer's identifier.

Claude Commerce Agents, the code in Anthropic's anthropics/commerce-agents repository, binds identity when the session starts. The host, meaning the business's application around the agent, authenticates the caller and opens a session with the principal it resolved. For the shopping agent the principal is a customer id. For the merchant agent it is a merchant id together with an operator. Each backend method, the code that talks to the business's systems, receives the session object and reads the identity from it. No route and no tool argument ever carries a user id, so the model has no such argument to fill in.